**What are the moving parts of the cookbook analyst, and can I use my own data?**

*Skimmed the Claude Cookbook data analyst for Claude Managed Agents. Give me the overview, and tell me how much changes for a different CSV.*

The flow has four parts: a reusable environment and agent, a session that mounts the CSV, a live event stream, and a downloaded HTML report. For another dataset, leave the environment and agent alone, swap in your file at the upload step, and re-run from there. In Python:

```python
DATA_PATH = Path("example_data/data_analyst_agent/sales_data.csv")  # point this at your CSV
with DATA_PATH.open("rb") as f:
    dataset = client.beta.files.upload(file=(DATA_PATH.name, f, "text/csv"))
```

A zip of CSVs is also accepted. The sample task message describes e-commerce orders and lists their columns, so edit it to match your data.